**Need connector, plugin and skill activity for our org. Which Rust calls?**

Use three `list` methods under `client.organization().analytics()` in the Anthropic Rust SDK. Each sends a `GET` request and returns a `Page` when awaited:

- Connectors: `connectors().list(ConnectorListParams)` calls `GET /v1/organizations/analytics/connectors` and returns `Page<AnalyticsConnectorActivity>`.
- Plugins: `plugins().list(PluginListParams)` calls `GET /v1/organizations/analytics/plugins` and returns `Page<AnalyticsPluginActivity>`.
- Skills: `skills().list(SkillListParams)` calls `GET /v1/organizations/analytics/skills` and returns `Page<AnalyticsSkillActivity>`.

Keep `analytics()` in the chain. Without it you reach different resources: `client.organization().plugins().list(...)` returns `Page<Plugin>` from `GET /v1/organizations/plugins`, and `client.skills().list(...)` returns `Page<Skill>` from `GET /v1/skills`.

```rust
// params: ConnectorListParams
client.organization().analytics().connectors().list(params).await
```